**Decision guide: matching a macOS Zoom meeting app to a scenario**

A developer planning a macOS app on Zoom's Meeting SDK can compare the plan against the example scenarios in the Zoom plugin, a partner-built Claude plugin kept in anthropics/knowledge-work-plugins on GitHub. The questions below point to each pattern.

*Is quick rollout the main goal?* The enterprise desktop collaboration app fits. In that scenario the app embeds the default UI to ship fast, adds policy-based host controls, and logs meeting lifecycle and quality stats for support analytics.

*Does the app need its own branded layout, or control over tool access?* The media-rich custom meeting app is the match. It is built on custom UI for those two purposes and integrates share, annotation and immersive features. A default UI fallback stays in place for release safety.

*Will the app host sessions where controls depend on a person's role?* The training operations console covers this case. It hosts meetings with role-aware controls and relies on breakout and participant controllers. Before broad deployment, it adds upgrade compatibility checks.

Control appears in all three patterns in a different form. The enterprise app ties host controls to policy, the media-rich app uses its custom UI to control tool access, and the training console makes its controls aware of roles.

Each pattern also carries one practice aimed at running or shipping the app: logging for support analytics in the enterprise app, a default UI fallback in the media-rich app, and upgrade compatibility checks ahead of broad deployment in the training console.